Contract-Factory — Sociétés & SIREN, a plugin on the Claude marketplace that uses official data from France's National Business Register (RNE), can list the establishments of a French company together with their SIRET numbers. It also supports a lookup that starts from an individual: given a person, the plugin can find every company that the person manages. Both functions appear in the French and the English descriptions on its listing.